# Questions and answers: cleaning up after the Claude Code GitHub Action

**We deleted our workflows. Should the Claude GitHub App go too?**

Only if nothing else depends on it. Other Claude features, including Code Review and web auto-fix, use the same app. If your team uses neither those nor any other feature that needs it, uninstall the app under GitHub Apps in the repository or organization settings.

**We ran the action through a cloud provider. What extra cleanup is there?**

Two additional jobs apply. Delete the provider secrets, which have names such as `AWS_ROLE_TO_ASSUME` or follow the `GCP_*` or `AZURE_*` patterns. Then uninstall the custom GitHub App and remove its two secrets, `APP_ID` and `APP_PRIVATE_KEY`.

**Where might our Anthropic credential be stored?**

Look for a repository secret named `ANTHROPIC_API_KEY` (a Claude API key) or `CLAUDE_CODE_OAUTH_TOKEN` (an OAuth token for a Claude subscription). If the credential was shared across repositories, it also needs deleting from the organization-level Actions secrets.

**Does deleting the secret disable the credential?**

No. The credential stays valid after the GitHub secret is deleted. To retire an API key completely, delete the key in the Claude Console too.

**We are keeping the action in other repositories, but the colleague who ran `claude setup-token` for our shared secret is leaving. Does that matter?**

It does, because an OAuth token is tied to the subscription of the person who generated it. A secret shared across repositories should be a Claude Console API key that continues to work after its creator leaves, such as a service account key scoped to one Console workspace.